The chat bar in Claude Cowork is where a user chooses the destination for output from the Legal plugin's `/brief` skill. The chosen place must be one that Claude can read, edit, and save to. There are two options: a working folder in the desktop app, or a project. With one selected, every brief ends up somewhere the user can find it later.